A warehouse software contractor has to print scannable labels from a .NET service. Retail cartons need one style of code, internal bins need another, and shipping documents need a dense two-dimensional square. He would rather generate the images in code than paste them in by hand.

The DevExpress Office & PDF File API plugin in the Claude marketplace includes a skill for this, `devexpress-office-file-api-barcode`. It is for building .NET applications with the DevExpress Barcode Generation API, which creates barcode images programmatically. The listing says to use the skill when generating QR codes, Data Matrix, Code 128, EAN, UPC, PDF417, Aztec or GS1 codes, so the contractor can check each label type against that list. Barcode is one of ten skill areas the plugin lists for headless .NET document automation.